A developer at a public library consortium stores a secret so that Claude can query the catalog service, and is told that something matching is already there. She isn't sure whether she double-clicked or a colleague got there first.

The Claude Tag API, in beta for Claude Enterprise organizations, returns `credential_already_exists` with status `409` when another credential in the same Bundle has identical `allowed_hosts` and `path_prefixes`. The response gives that credential's ID in `error.details.credential_id`.

Her next step depends on what happened before. If she resent a request to add the credential, the match is usually the one that her first request created, and she has nothing more to do. In any other case she should read the existing credential before changing it, because it might hold someone else's secret, and she couldn't restore that.